Subtask descriptions in Nadia's weather-station data pipeline keep growing clauses like "if the earlier check found gaps, repeat for each sensor, then total the results." She is squeezing program logic into plain text.

The limit comes from Claude Platform's Python orchestration mode example, which is deliberately small. Its Workflow tool accepts only a flat list of subtask strings and runs them as parallel subagents:

```python
results = list(pool.map(run_one, subtasks))
```

A verification wave follows, but the list itself has no way to express branching, loops or reduce steps, which combine many results into one.

For plans like Nadia's, a production harness typically uses sandboxed orchestration scripts. The model emits a short orchestration program containing the branches, loops and reduce steps, and the harness executes that program inside an isolated interpreter.